## Deciding whether to accept a file before any bytes move

An MCP server gets to approve a file from Claude while it has only a description of it:

```json
"file": { "id": "file-1", "name": "Q3 report.pdf", "mimeType": "application/pdf", "size": 41204133, "digest": { "algorithm": "sha-256", "value": "..." } }
```

From these details, it should confirm the user's write access to the destination and check quota, type, and size. An acceptable file doesn't cause the tool to run yet. The server instead answers with an upload request asking Claude for the file. This approval step is the upload's first `tools/call`, in the experimental `io.modelcontextprotocol/files` extension that Claude connectors use for file transfers.